`MountPath` sets the path at which a GitHub repository is mounted in a Claude Managed Agents session. It belongs to the Go SDK's beta struct `anthropic.BetaManagedAgentsGitHubRepositoryResourceParams`, and its value is wrapped, as in `anthropic.String("/workspace/repo")`. Its two neighbors are written differently: `URL`, the repository address, and `AuthorizationToken`, the GitHub token, both take plain Go strings with no wrapper.

```go
repo := &anthropic.BetaManagedAgentsGitHubRepositoryResourceParams{
    URL:                "https://github.com/org/repo",
    MountPath:          anthropic.String("/workspace/repo"),
    AuthorizationToken: "ghp_your_github_token",
}
```